Adoption resistance, inconsistent results and missed opportunities to reimagine how software gets built are the problems that often follow a haphazard rollout of agentic coding, according to Anthropic. A successful deployment at scale, by contrast, brings faster development cycles and lets engineers spend their attention on architecture and innovation instead of repetitive implementation work. This comparison is drawn in the foreword of Anthropic's guide on scaling agentic coding across an organization.